To avoid duplicate actions in a Zoom Meeting SDK app on Android, keep callback, promise and event handlers idempotent, so that running one twice does not repeat its action. Reconnects and waiting-room transitions also need explicit handling, and each change in meeting or session state should be matched to the participant's identity and role. These rules come from the fourth check of the Meeting SDK Android 5-Minute Preflight Runbook in the Zoom plugin for Claude.